**Q: I thought the agent forwards my question to its tool word for word. In the Claude Cookbook's LlamaIndex multi-document example, the tool got different text than I typed. Is something broken?**

Nothing is broken. In the "Multi-document agents" notebook (Python, published March 2, 2024, LLM set to Claude Opus 5.5), the city's `ReActAgent` writes the tool's argument itself. That argument is printed as the Action Input, has the form `{'input': '...'}`, and may reword your question. The notebook's query "Who and when was Houston founded?" produced:

```
Action: vector_tool
Action Input: {'input': 'Who founded Houston and when was it founded?'}
```

Similarly, "Summarize about the sports teams in Boston" became `{'input': 'Summarize the sports teams in Boston'}`. Rewording does not always happen: "What is the population of Toronto?" was passed to `vector_tool` unchanged.